The trade-study-report skill in the Claude for Manufacturing plugin distinguishes a finding from an artifact. A trade-study ranking that holds only at exactly the weights as typed is, in the skill's words, not a finding but "an artifact of where the sliders happened to sit." The tool for telling one from the other is the sensitivity analysis, which moves the criterion weights and checks whether the ranking survives.